**Q: I kicked off Claude Code in my terminal this morning. Why doesn't that session show up in my project?**

Because you started it yourself. A Claude Code session launched from your terminal or IDE sits outside your projects. In Projects (public beta), the threads are sessions that Claude starts and tracks from the project conversation, and a local session you opened on your own isn't one of them.

The work isn't stranded, though. You can bring what a local session did into a project, and the same option exists for a cloud session that you started yourself. The menu choice is **Move to project** for a chat or cloud session, or **Continue in project** on sessions whose menu offers that wording.